Twenty-three notes sit in a spreadsheet after a developer inspects the test suite for an invoice-extraction tool built on the Claude API. She wants to know which notes could make the accuracy figure point the wrong way.

Anthropic's eval health checklist answers this. An eval is a set of cases run and scored to compare models, prompts or configurations. Its most severe defects are the ones likely to make the numbers actively misleading:

- infrastructure errors scored as failures
- "no answer" conflated with "negative"
- reachable ground truth
- gold (reference) answers derived from a model under comparison
- a train/test split selected by score
- a noise floor larger than the effect sought
- a non-deterministic judge

She checks each note against these seven. Two match: timeouts count as wrong extractions, and one of the compared models wrote the reference totals. Those two open her audit report.